**I assumed the build-tam skill in Deepline only estimates market size and gives you a number. Does it stop there?**

No, it goes further than a size estimate. The build-tam skill in the Deepline plugin for Claude builds a Total Addressable Market (TAM) list, and it does so in three steps. First it sizes the audience. Next it sources companies from ICP filters, the criteria that describe the kind of customer you are targeting. Finally it finds contacts at those companies at scale. The result is a list of companies and people, with sizing as only the opening step.